**Q: I figured everything in the Claude connector directory could be deployed to Claude Desktop on 3P. True?**

Not quite. You can deploy any MCP server, public or internal, that users' devices can reach over HTTPS. That covers connectors in the Claude connector directory (claude.com/connectors) as long as they don't carry the "Made by Anthropic" label. Connectors with that label run on Anthropic infrastructure and are available only in standard Claude Desktop, with one exception: Microsoft 365, which ships inside the 3P app as a built-in connector. Check a directory listing for the label before you plan to add it as a managed MCP server.